"Build a budget tracker" is a good request to Claude, but adding expense input by category, a pie chart breakdown and an over-budget warning is better. Naming the audience matters too: a flowchart for new employees comes out differently from one for the engineering team. Timing helps, because Claude understands the problem by the end of a conversation. Wording decides the form: "Summarize our Q3 results" returns a chat reply, whereas "turn our Q3 results into a one-page doc for the leadership team" (docs are on paid plans) returns shareable, editable work, which Claude calls an artifact.